**Leaving the `for` loop once a subagent finishes its turn**

A Python script reading a child thread in Claude Managed Agents (beta) needs a signal that this particular thread is done. The break condition from the session-level preview example, `session.status_idle`, is not the one the thread example uses. When a thread's turn completes and it goes idle, the platform emits `session.thread_status_idle`, and the thread reader stops there:

```python
for event in stream:
    if event.type == "session.thread_status_idle":
        break
```